**Q: I truncate resumed sessions in the Python Agent SDK to undo one user turn. How can I guard against cutting off more than that turn?**

Add `resume_drops_turn` to `ClaudeAgentOptions`. The `resume_session_at` option loads a resumed conversation only up to and including a given message, and `resume_drops_turn` takes the UUID of the user prompt whose turn that truncation discards. If the discarded range holds entries that can't be attributed to that turn, the CLI refuses the resume.

```python
from claude_agent_sdk import ClaudeAgentOptions

options = ClaudeAgentOptions(
    resume="<session-id>",
    resume_session_at="<message-uuid>",
    resume_drops_turn="<user-prompt-uuid>",
)
```

You need Python Agent SDK 0.2.137 or later and Claude Code v2.1.223 or later. The CLI bundled with those SDK versions satisfies the second requirement.